An information-only control is one of the three kinds of control in claude.ai Security posture, where a control is an item on the list that the page evaluates. What sets this kind apart is that it has no recommended value. Nothing decides a rating for it, so Security posture reports the control without rating it. `allowed_invite_domains` is an example of an information-only control.